**The "From Basic Auth to OAuth" migration**

"From Basic Auth to OAuth" is a before-and-after example in plugin-dev's MCP authentication reference for Claude Code plugins that connect to Model Context Protocol servers. The Basic header is dropped, and a plain SSE configuration with a URL takes its place. The reference lists four benefits: better security, no credential management, automatic token refresh and scoped permissions.

Before:

```json
{
  "headers": {
    "Authorization": "Basic ${BASE64_CREDENTIALS}"
  }
}
```

After:

```json
{
  "type": "sse",
  "url": "https://mcp.example.com/sse"
}
```